Visitors to a real-estate listing site can ask a chat assistant for a 3D walkthrough of a home. Rendering takes minutes, and the TypeScript backend leaves the chat frozen until it ends.

Async tools on the Claude Messages API solve this. The backend replies to the render call at once with a `tool_result` marked as running and sends a second `tool_result` for that call when the walkthrough exists. The wait tool must be declared in `tools`; Claude calls it when nothing is left to do or say until a result arrives, and the backend does the waiting. Ten client retries help the loop survive a short API overload. No beta header is needed.

```typescript
const client = new Anthropic({ maxRetries: 10 });

const tools: Anthropic.ToolUnion[] = [
  // the render tool goes here, unchanged
  { type: "wait_20261101", name: "wait", max_wait_seconds: 600 },
];

const firstResult: Anthropic.ToolResultBlockParam = {
  type: "tool_result",
  tool_use_id: toolUseId,
  content: "Started the render. It is still running.",
  status: "running",
};
```

The block can't carry `is_error` alongside `status`.